Logs from a tabletop game master's helper show no internet lookups for most of a session, although the developer enabled them. Players said hello, asked for tavern names, requested dice odds and pasted a character sheet for review.

Nothing is broken. Having the Claude API's web search tool in a request does not make Claude use it every time. A supported model such as Claude Opus 5.6 replies directly when the request rests on stable knowledge. That covers established facts, math, science fundamentals and coding concepts, which accounts for the dice odds. It covers creative writing and brainstorming, such as the tavern names. Analysis of content already provided in the conversation, like the pasted sheet, needs no search either, and neither do greetings or other conversational turns. A question about a publisher's recent announcement is the kind that leads Claude to search.